**Q: I already have an Admin API key for our Claude organization. Admin outranks everything, so I can use it to send Messages requests too, right?**

No. An Admin API key can't call Claude. The name describes its job, which is working with the APIs that manage and report on an organization, such as the Admin API and the Compliance API.

Of the two kinds of Claude API key, the Developer API key is the one that works with Messages, Files, Managed Agents, and the other APIs that call Claude. Create one of those for your Messages requests, and keep the Admin API key for organization management. The Claude Console lists Developer API keys on its **API keys** page.